# Design note: replay and reconnection for Managed Agents async tools

**Scope.** A Python client drives one turn of a Claude Managed Agents session created with `async_tools={"type": "enabled"}`, and must carry on when its stream drops.

**Ordering.** A session stream delivers new events only. The client therefore opens the stream first and lists the history second, keeping the events that have `processed_at`. An event can then show up in both, so `handle` skips any ID it has already seen.

```python
while True:
    try:
        with client.beta.sessions.events.stream(session.id) as stream:
            history = [e for e in client.beta.sessions.events.list(session.id) if e.processed_at]
            for event in history:
                note_result(event)
            if any(handle(event) for event in itertools.chain(history, stream)):
                return
    except anthropic.APIError as error:
        if getattr(error, "status_code", None) in (400, 401, 403, 404):
            raise
    time.sleep(1)
```

Here `handle` processes one event and returns `True` when the turn is over.

**Results first.** The pass through `note_result` happens before any handling, so that replayed calls which were already answered are skipped. It adds call IDs to a `closed` set, reading `custom_tool_use_id` from `user.custom_tool_result`, `tool_use_id` from `agent.tool_result` and `user.tool_result`, and `mcp_tool_use_id` from `agent.mcp_tool_result`. A custom tool also consults `closed` ahead of any irreversible step.

**Failure policy.** Status codes 400, 401, 403 and 404 propagate. Every other `anthropic.APIError`, and a stream that simply ends without an error, leads to a one-second sleep and a fresh stream.

**Known gap.** Replay can surface a call from a subagent thread that has since terminated, and this loop could start it. Tracking `session.thread_status_terminated` events allows the client to discard those calls.

**Limits.** The records of handled events, closed calls and approvals are in-memory sets, which a restart erases. The design suits one turn at a time on a session created by the same process. Surviving a restart takes storage that outlives the client.